**A hard-coded URL found in code review**

A reviewer notices a string containing `claude.googleapis.com` typed into TypeScript code that uses the SDK for Claude Models on Google Cloud (Anthropic managed). The string should be removed, since the endpoint is never written by hand in SDK code for this platform. Given a project ID, a workspace ID and a location (default `global`), the beta client works out the URL itself. The fix is to provide those values, for example through `ANTHROPIC_GOOGLE_CLOUD_PROJECT` and `ANTHROPIC_GOOGLE_CLOUD_WORKSPACE_ID`, and leave the URL to `new AnthropicGoogleCloud()`.